A developer adapting classroom tools for her district builds a table of empty cells for students to record observations. In the preview, the empty rows shrink to thin strips with no room for a pencil.

The `k12-lesson-differentiation` skill in anthropics/k12-teacher-skills names this problem and its fix. A row left to size itself around empty cells collapses to almost nothing. For that reason, the skill's rendering instructions tell Claude to set a height on every row someone writes in on a printable page. A student's cell gets about an inch and a half, and the youngest students get up to two inches. The developer can apply the same rule to her own table: give each writing row an explicit height instead of letting the empty content decide it.